Staff at a public library report that their catalogue assistant sometimes prints nothing at all. Hana, who built it in Python on the Messages API and an MCP (Model Context Protocol) server, only prints whatever text comes back, so she cannot tell what happened.

The field to read is `stop_reason` on the Messages API response, which says why Claude stopped. Unless a client checks it, a refused or cut-off reply can look like an empty answer. The Python client in the MCP client tutorial (2026-07-28 version) gives `refusal`, `max_tokens` and `tool_use` their own handling. Any other value, usually `end_turn`, counts as a complete reply. After ruling out the first two, it finishes like this, skipping empty replies because the API rejects an empty assistant message:

```python
if response.stop_reason != "tool_use":
    if response.content:
        self.messages.append({"role": "assistant", "content": response.content})
    break
```